**The portal wants a PHI confirmation for our current org**

*Chatty question, sorry. We've got a BAA with Anthropic and Legacy ZDR from way back. I'm partway into EFS setup and could confirm that our existing organization is PHI-free. Go ahead?*

Stop before confirming. A company that has both a Business Associate Agreement (BAA) with Anthropic and Legacy Zero Data Retention (ZDR) should use Enterprise Frontier Safeguards (EFS, in beta) in a new organization.

For the organization you have today, don't state that it's free of protected health information (PHI). This holds for both channels: the Verification Portal and your Anthropic account team. Passing the same confirmation along through a person rather than the portal is not a way around it.